**Q: Can I message a running Claude Code self-hosted session from a terminal?**

Yes. Use the `claude` CLI with `-p` for the message text and `--cloud` for the session you want to reach:

```bash
claude -p "your message" --cloud <session-id>
```

Each run of this command posts one message to the session. Replace `<session-id>` with the session's ID or its claude.ai/code URL, and make sure you're logged in with `claude auth login` on the machine you use. The target here is a session already running on a self-hosted environment, meaning a Claude Code cloud session executed by a runner process on infrastructure your organization operates. That feature is in public beta on Team and Enterprise plans.